The pause endpoint of a self-hosted Claude Managed Agents server takes a `POST` with no request body, as shown here with the server API key for authentication:

```bash
curl "$ANTHROPIC_BASE_URL/v1/agents/agent_local_011CYm1BLqPXpQRk5khsSXrs/pause" \
  -sS \
  --fail-with-body \
  -X POST \
  -H "x-api-key: $ANTHROPIC_API_KEY" \
  -H "anthropic-version: 2026-10-21" \
  -H "anthropic-beta: managed-agents-2026-04-01"
```

Substitute your own agent's ID. The call is destructive. It ends the sandboxes of all the agent's sessions, whether busy or idle, and those of coordinators' sessions in which the agent is running a command. Processes, logs and files kept outside a `/workspace` volume don't return when you unpause.